Black Duck Security Scanner, a Claude marketplace plugin for AI-powered vulnerability scanning via Black Duck Signal, exposes its scan results as MCP resources. MCP is the Model Context Protocol. According to the plugin's listing, the results are made available in this form "for detailed AI-driven analysis." Producing them involves transmitting the scanned source content to Black Duck's remote analysis endpoint for processing.